A bot that runs with no display in Docker or WSL, captures YUV420 video and PCM audio, and feeds custom media back through a virtual camera or mic fits what one C++ library is optimized for. The same library can capture or inject screen-share data, record sessions to Zoom cloud, stream to RTMP endpoints, transcribe speech to text in real time, and integrate with the Qt and GTK UI frameworks. That library is the Zoom Video SDK for Linux, and this description of it comes from the Zoom plugin's `video-sdk/linux` skill in anthropics/knowledge-work-plugins.